# Questions and answers on memory preconditions

These answers cover preconditions in the beta Memories API for Claude Managed Agents memory stores. A precondition is a condition on a memory's current state that has to hold before a change applies.

**Must an update include one?**
No. `BetaManagedAgentsPrecondition` is optional, and an update that omits it is unconditional.

**Which kinds exist?**
Currently `content_sha256` is the only supported variant. Its object is `BetaManagedAgentsContentSHA256Precondition`, and it lets the update apply only if the memory's current content has the hash given in `content_sha256`.

**What happens on a hash mismatch?**
The request fails with HTTP status 409. The caller should retrieve the memory and retry.

**Can an update succeed with a hash that doesn't match?**
Yes, in one situation. If the memory already holds exactly the requested `content` at exactly the requested `path`, the request succeeds although the hashes differ.

**Does a rename change what is checked?**
It doesn't. The precondition describes the memory being updated as it stands now. When the update changes `path`, the check still refers to that memory's current content and says nothing about the destination path.

**Which error reports the failure?**
`BetaManagedAgentsMemoryPreconditionFailedErrorObject`, with the type `"memory_precondition_failed_error"` and an optional `message`. It is returned with status 409 whenever a request's precondition doesn't hold for the memory's current state.

**Do deletes have a similar check?**
They do. On an update the condition goes in `precondition`, and on a delete it is `expected_content_sha256`. A failure of either one produces this same error.